Two return types worry a Python developer who has Claude Opus 5.5 arranging pages in a yearbook company's desktop layout program. Her screen-grab function hands back a list, her click and typing functions hand back text, and she has begun writing a converter to make them uniform.

The converter is unnecessary. For the computer use toolset (`computer_toolset_20260801`) on the Claude API, the `content` of a `tool_result` can be a string or a list of content blocks. In the sample Python handlers, `screenshot` yields a list holding the image, while `left_click` and `type` yield brief strings:

```python
def type_text(text):
    return f"typed: {text}"
```

A click similarly reports "clicked at (x, y)" with the numbers filled in. Whichever form arrives, one assignment stores it, where `handle_computer_action` is the function that picks the handler and `block` is Claude's call:

```python
result["content"] = handle_computer_action(block.name, block.input)
```